Finished campaigns leave stale material behind at an advertising agency on Claude Enterprise, and each quarter an assistant removes old Claude chats and projects by hand. A developer wants to script the cleanup and commit the credential beside the code so the scheduler can find it.

The Compliance API supports the cleanup. A Compliance Access Key with the `delete:compliance_user_data` scope can delete chats, files, projects and code artifacts. Deletion is permanent, so anyone who finds that key in the repository could erase the agency's work.

The key belongs in a secrets manager, treated like a production database credential. It is never stored in source control or in SIEM forwarder configuration, meaning the settings of a process that ships events to a security monitoring system. Console Admin API keys (`sk-ant-admin01-...`) follow the same storage rule.